What does a Ruby program have to supply to open a stream from the Claude API? It supplies the familiar pieces of a message request: which model to use, a token limit and the list of messages. With the Anthropic Ruby SDK, a request for a limerick can name the model with the symbol `:"claude-opus-5-6"`, set `max_tokens` to 64000 and send a single user turn. These keyword arguments go to `client.messages.stream`, which hands back the stream.

```ruby
messages = [{ role: "user", content: "Write a limerick about rain" }]

stream = client.messages.stream(
  model: :"claude-opus-5-6",
  max_tokens: 64000,
  messages: messages
)
```